A person can add a connector in Claude and come back with a new account created and the connector already connected. The work is done by the connector's authorization server, the component that handles its login, which signs the person in with Claude and creates the account. The process begins when the person adds the connector from a chat suggestion or from its listing. With Sign in with Claude (beta) and the dialog box turned on for the listing, Claude then offers **Continue with Claude**.